An existing prompt may contain a rule that discourages the model from reporting on its progress while it works. Such a rule deserves attention when the model is Claude Fable 5.1, whose tendency in long turns full of tool calls is already to send few user-facing updates. Delete whatever instruction suppresses those updates, and after that state explicitly that you want them. That sequence is the recommended way to keep users informed on Claude Fable 5.1.